A bootcamp student named Connor wanted Docker to run outside Claude Code's isolation, so he added the single word `docker` to his settings. When Claude ran `docker ps`, the command was still isolated.

The entry was too narrow. Each item in Claude Code's `sandbox.excludedCommands` list uses the same syntax as the content of a `Bash(...)` permission rule. It can be an exact command, a prefix such as `docker *`, or a wildcard pattern. A pattern with no wildcard is an exact match, so `docker` matches only `docker` with no arguments. To cover subcommands, Connor needs the prefix form:

```json
{
  "sandbox": {
    "excludedCommands": ["docker *"]
  }
}
```

A tighter pattern like `docker compose *` works if he only needs that subcommand. Whatever he excludes still passes through the regular permission flow, and it can run unsandboxed with his own access to files, credentials, and hosts.